A developer building an invoice-filing agent for a freight company wants Claude to attach PDFs to a carrier's web portal. She switches on uploads in her Python browser driver, and the program fails at startup, before any page loads.

The failure is deliberate. In the beta browser toolset of Anthropic's Python and TypeScript SDKs, which connects Claude's browser use tool to a driver you supply, two members (the actions Claude can call) are off by default: `javascript_exec` and `file_upload`. Enabling either one without a `confirm` callable makes the toolset constructor raise a configuration error.

The fix is to pass `confirm`, a function that approves or refuses calls:

```python
browser = MyBrowser(
    backend,
    configs={"file_upload": {"enabled": True}},
    confirm=confirm,
    url_policy=url_policy,
    file_policy=file_policy,
)
```

Here `MyBrowser` is her driver class, and `confirm`, `url_policy` and `file_policy` are her approval function, URL check and upload rules.